Running Claude Code on Google Cloud (Google managed) with a model older than Claude Opus 4.5, Claude Sonnet 4.5, or Claude Haiku 4.5 leaves one MCP capability unsupported. An Azure-hosted deployment on Microsoft Foundry lacks support for the same capability. In both setups you can still use MCP servers in Claude Code, and the unsupported piece is tool search.